**Access controls for Claude Code dynamic workflows**

Dynamic workflows, the Claude Enterprise feature for running large engineering tasks in one Claude Code session, have three access controls:

1. On Enterprise plans with custom roles, grant or restrict the capability per group. Only members whose role is "Custom" are affected.
2. Disable it org-wide in `managed-settings.json`, which holds before and after June 8, 2026:

```json
"disableWorkflows": true
```

3. After June 8, 2026, an owner can toggle Workflows off under Organization settings > Claude Code.

Managed settings and custom role permissions are compared per user, and the more restrictive one applies.